**Q: My agents on Claude Managed Agents finish a session and whatever they figured out seems to go nowhere. Is there an example of turning old sessions into something later runs can use?**

Yes, the Claude Cookbook recipe "Dreaming with a dynamic workflow" (November 2026, by Brad Abrams) builds this. The "dream" in the title is a Claude Managed Agents dynamic workflow that reads sessions after they have finished and distills them into a wiki-style memory store. Future sessions mount that memory store read-only, so they can consult what earlier sessions produced but cannot write to it through that mount. The workflow can run every night from cron, which saves you from starting it by hand. The recipe describes the result as a small working dream for your agents.